**When to run the Claude Office add-in export**

The Claude Office add-in export in Anthropic's `claude-for-msft-365-install` plugin should be run when the machine or the storage location is about to change. That includes a PC or Mac being rebuilt, reimaged or handed to someone else, since Anthropic cannot restore the data. It also includes roaming-profile or FSLogix cleanup and Edge policies like `ClearBrowsingDataOnExit`, which wipe the browser profile that the add-in stores its data in.